When Claude can't answer in time, a climbing gym's PHP help widget should show the front-desk phone number. Right now visitors see an error page, since the developer wasn't sure which exception signals that the waiting is over.

With the Claude API PHP SDK, a timed-out attempt is retried first. After the retries are used up, the call throws `Anthropic\Core\Exceptions\APIConnectionException`, and that is the class to catch:

```php
use Anthropic\Core\Exceptions\APIConnectionException;

try {
    $message = $client->messages->create(
        model: 'claude-opus-5-6',
        maxTokens: 1024,
        messages: [['role' => 'user', 'content' => 'When does the gym open?']],
    );
} catch (APIConnectionException $e) {
    echo "Please call the front desk.\n";
}
```

The timeout itself has to be set on the HTTP client, for example `'transporter' => new GuzzleClient(['timeout' => 5.0])` in `requestOptions:`, because the SDK doesn't enforce its own `'timeout'` option.